Adjusting a schema by hand after the Python SDK has rewritten it requires getting hold of the rewritten version before any request leaves. `client.messages.parse()` goes on to send what it transforms, so for Claude structured outputs the tool that hands the result back is `transform_schema()` from the `anthropic` package. It moves constraints the API doesn't support into field descriptions and stops there.

```python
from anthropic import transform_schema

transformed = transform_schema(my_schema)  # my_schema: a raw JSON schema
print(transformed)                         # inspect and edit
output_config = {"format": {"type": "json_schema", "schema": transformed}}
```